`/review-fi-portfolio`, a command in the LSEG Financial Analytics Plugin in Anthropic's anthropics/financial-services repository, draws on three kinds of tools: LSEG bond pricing, YieldBook analytics and yield curve tools. For domain knowledge, the command refers to a separate skill called `fixed-income-portfolio`, which covers portfolio analytics and scenario analysis. The command file states: "This command uses LSEG bond pricing, YieldBook analytics, and yield curve tools."